# Questions and answers on the openshell-policy issue list

These answers cover `ISSUES.md` from the openshell-policy reference in anthropics/claude-quickstarts, which reports what the project observed running NVIDIA OpenShell 0.1.2 with the docker driver.

**What do the eight numbered issues cover?** Two concern audit data: OCSF JSON is never written under the docker driver, and the log stream holds OCSF events as text only. Two concern policy proposals: the policy advisor guide never reaches the workload, and draft policies carry both `port` and `ports`. Two affect gateway startup: `config preflight` passes a docker-driver TLS config that cannot start, and a crash-looping gateway leaves a container that blocks the next start. One says denied connections are refused instead of receiving the documented 403. The last notes that Docker Desktop needs the gateway on the VM's host network, an undocumented setup trap on macOS.

**What did an OCSF event look like in the stream?** `WatchSandbox` and `GetSandboxLogs` returned a `SandboxLogLine` with `level: "OCSF"` and a `message` such as `NET:OPEN [INFO] ALLOWED /usr/bin/curl(0) -> example.com:443 [policy:r engine:opa]`. Its `fields` map, documented as holding structured key-value fields from the tracing event, was empty on all lines.

**Why could no proposal be proved?** Every endpoint in the gateway's policies had `port: 443` alongside `ports: [443]`, including the rule in a pending proposal fetched with `GetDraftPolicy`. When `openshell-prover check` compared the YAML-converted `candidate_effective_policy` with a boundary (the file setting an agent's maximum network access), it returned `unsupported`: `candidate policy rule '<name>' has no unambiguous host and port`.

**Is anything listed without a number?** Yes, two items. Binary rules extending to child processes is marked as not an issue, and sandbox JWT expiry is marked as not yet re-checked on 0.1.2.